# Worked Example: Researching a Device Before Drafting a Protocol

Suppose a researcher has an idea for a medical device and wants to see the trial landscape first. She invokes the clinical-trial-protocol-skill from Anthropic's anthropics/life-sciences repository and selects Research Only mode. After she provides information about the device, the skill researches similar clinical trials, FDA guidance and regulatory pathways, then delivers a research summary as a formatted .md artifact.

She reads the summary's seven sections in turn:

1. **Intervention Overview** states the type, indication, description and mechanism of action.
2. **Similar Clinical Trials** lists the top 5-10 trials with NCT ID, title, phase, status and key findings.
3. **FDA Regulatory Pathway** names a recommended pathway, with template examples including 510(k), PMA, De Novo, IND, NDA and BLA, and gives the rationale and key requirements.
4. **FDA Guidance Documents** lists relevant guidance.
5. **Study Design Recommendations** suggests a study type such as RCT or single-arm, a phase, primary endpoints based on similar trials and preliminary sample size considerations.
6. **Key Insights and Recommendations** synthesizes advice for protocol development.
7. **Next Steps** applies if she wants to proceed to a full protocol.

The completion message condenses this into four items: the count of similar trials, the recommended pathway, the count of FDA guidance documents and the recommended study design. It then offers to continue with full protocol generation or to exit. She continues, so the skill sets `execution_mode = "full_protocol"`. With Steps 0 and 1 already finished, the full workflow starts from Step 2.